Eighteen tools are available to Claude for estimating work in Verisk's XactRestore. They span five subjects: jobs, projects, the rooms or areas of an estimate, construction line items, and company information. Line items account for the largest share with seven tools, while company information has a single tool, `GetCompany`. All 18 come with the Claude marketplace plugin named Verisk XactRestore.